**A colleague told me that a tokenizer swap means rewriting our request builder and response parser for Claude Haiku 5.5. Is that right? We're on Claude Haiku 4.5 today.**

Not on account of the tokenizer. Claude API requests and responses have a shape that is independent of how text is split into tokens, so the newer tokenizer in Claude Haiku 5.5 requires no structural edits. What shifts is every quantity you express in tokens: prompt sizes, `max_tokens` settings and cost estimates. The same text counts as approximately 30 percent more tokens than on Claude Haiku 4.5, varying by content.

Separate changes in Claude Haiku 5.5 can still touch that code. For example, adaptive thinking is on by default, so a response may begin with `thinking` blocks, and your parser should select content blocks by `type` instead of position.